Before a busy season, a wedding photographer wants to review her money with Claude: how much of her equipment budget is gone, what she paid a second shooter and when, and what is still waiting for her approval. Her books are in Orla, and she asks how much of them Claude can see.

According to Orla's listing in the Claude marketplace, the Orla connector reads what the user can read. That covers accounts and balances across every rail, transactions with their dates and payees, and her own categories. It also covers budgets together with what has been spent against them, what the space is worth right now, and shared expenses with who owes whom. The queue of payments waiting for a human signature is readable too. Her three questions map to budgets, transactions and that payment queue.